**When a Foundry deployment isn't named after its model**

Suppose that your Microsoft Foundry deployment of `claude-opus-5-6` is called `team-a-opus`. Requests to Foundry identify a deployment, and a self-hosted Claude Managed Agents server fills in the model ID as the deployment name. Without a mapping it would send `claude-opus-5-6`, which doesn't match. The fix is the entry `claude-opus-5-6: team-a-opus` in the server's settings file, under `inference.model_id_overrides`.